Suppose a team wants faster Claude API replies and plans to drop effort, the main control over how readily Claude thinks, from `high` to `medium`. Before release, the team should run one set of requests at both settings. The comparison covers answer quality, latency, output tokens, and the frequency of thinking. The same with-and-without test is recommended before shipping any change to adaptive thinking, where Claude sets its own reasoning depth per request, including a change of prompt wording.